**Cleaning the data when the loss turns to NaN**

Filtering with `sc.pp.filter_cells(adata, min_genes=200)` and `sc.pp.filter_genes(adata, min_cells=3)` (scanpy calls on an AnnData object) removes problematic cells and genes, and `adata = adata[adata.X.sum(axis=1) > 0].copy()` drops any cell whose counts sum to zero. Training then runs with `model.train(max_epochs=200, early_stopping=True)`, relying on gradient clipping described as built into scvi-tools. These steps target bad data, numerical instability and learning rate issues, the three causes of a NaN training loss named by the scvi-tools troubleshooting guide in Anthropic's Bio-Research plugin, in the repository anthropics/knowledge-work-plugins.